# How to check a Claude Code plugin before sharing it

These steps use plugin changes that arrived in Claude Code 2.1.139 through 2.1.142, between May 11 and May 14, 2026.

1. **Inspect the inventory and cost.** Run the command below, added in 2.1.139 (May 11, 2026) to show a plugin's component inventory and projected per-session token cost. From 2.1.142 (May 14, 2026), both this command and the `/plugin` details pane also showed the LSP servers a plugin provides.

   ```bash
   claude plugin details <name>
   ```

2. **Look for ignored folders.** A default component folder such as `commands/` is silently ignored when `plugin.json` sets the matching key. Version 2.1.140 (May 12, 2026) made plugins warn about this in `/doctor`, `claude plugin list`, and `/plugin`.

3. **Confirm the skill layout.** Version 2.1.142 began surfacing a plugin as a skill when it had a root-level `SKILL.md` and no `skills/` subdirectory. The change covered plugins meeting both conditions.

4. **Refer to the project directory by variable.** In 2.1.139, plugin configs gained the ability to reference `${CLAUDE_PROJECT_DIR}` in commands, and MCP stdio servers began receiving `CLAUDE_PROJECT_DIR` in their environment, as hooks do.

5. **Consider installers with no GitHub SSH key.** Version 2.1.141 (May 13, 2026) added the `CLAUDE_CODE_PLUGIN_PREFER_HTTPS` environment variable, which cloned GitHub plugin sources over HTTPS instead of SSH.